**Shipping a color theme to Claude Code users**

To make a color scheme selectable in Claude Code's `/theme` picker for everyone who uses your plugin, write it in the format that personal themes in `~/.claude/themes/` use. The label in the picker comes from the `name` inside the file. By default Claude Code finds plugin themes by scanning a folder, so save the file as `themes/<slug>.json`, for example `themes/dracula.json`. That scan no longer happens once the plugin manifest sets the `experimental.themes` key.